Wednesday 5 August 2026 is the shutdown date that the Asana plugin README gives for an older Asana endpoint. Anyone still pointing Claude Code at `https://mcp.asana.com/sse` is using that endpoint, the deprecated V1 beta MCP server. Its replacement is the V2 server at `https://mcp.asana.com/v2/mcp`, and this is the one targeted by the Asana plugin in the anthropics/claude-plugins-official GitHub repository.